**Decision guide: gaps in a science lesson request**

Teachers' requests can leave details out. Anthropic's `k12-lesson-plan-creation` skill gives Claude a rule for each kind of gap in a science request.

**No grade level?** Ask this first. Grade band is the primary structural branch of the lesson:

- K–2 uses concrete phenomena, teacher-facilitated sensemaking, and oral and drawn models.
- 3–5 is transitional: written Claim-Evidence-Reasoning begins, with mechanistic models and simple data analysis.
- 6–8 is integrated across disciplines, with quantitative reasoning and formal argumentation.
- 9–12 brings mathematical modeling, extended investigations and societal/ethical dimensions.

**No topic or standard?** This is the second question in priority. A topic, a state code or an NGSS Performance Expectation code like `MS-LS2-3` answers it.

**No unit position or state?** Unit position is asked third, when it is helpful context. State is asked fourth, and only when it cannot be inferred.

**No anchoring phenomenon or unit context?** Draw on calls to the Learning Commons Knowledge Graph, the connector to academic standards. Any selection Claude makes of standard or phenomenon is flagged as suggested in Section 1 of the plan.

**Anything else missing?** Infer it. NGSS, a 45–60 minute length and universal access design are applied as defaults without comment.

**No Knowledge Graph connection?** Work from best knowledge and add the disclaimer footer. When the connection exists, use the Science guidance in `references/learning-commons-kg.md`.

**No sign of the OpenSciEd curriculum?** Treat the teacher as "not OSE-confirmed". OpenSciEd materials from the Knowledge Graph still serve as an HQIM design exemplar: their phenomenon selection, practice foci and task logic set the quality bar for original content. The plan omits OpenSciEd terminology, meaning no "consensus model", no driving question framing, and no references to OpenSciEd units or lessons.